# How to Structure a Support-Ticket Classifier Prompt Like Anthropic's Sample

Customer support is one of the scenarios, along with coding, in which Anthropic's AI agents solutions page claims that Claude is more advanced than other AI agents and calls it the leading model for agents. The same page shows a brief ticket-classification prompt rewritten into a longer, structured one after the request "Please include a rationale for the classification." The rewrite can be reproduced in five moves.

1. **Assign a specialist role.** The sample begins, "You are an AI assistant specialized in classifying customer support tickets."
2. **Wrap each variable in XML tags.** The variable `{{CATEGORY_LIST}}` goes inside `<category_list>`, and `{{TICKET_CONTENT}}` goes inside `<ticket_content>`.
3. **List the steps to follow.** The sample has four, running from careful reading of the ticket to a detailed explanation of the reasoning.
4. **Ask for analysis first.** The sample uses this block:

```
<classification_analysis>
In this section, break down your thought process:
– Quote the most relevant parts of the ticket content.
– List each category and note how it relates to the ticket content.
– For each category, provide arguments for and against classifying the ticket into that category.
– Rank the top 3 most likely categories.
</classification_analysis>
```

5. **Put the answer last.** A `<classification>` block closes the response. It holds a `<category>` tag for the chosen category and a `<reasoning>` tag for a concise summary of why it was chosen.

The sample ends with a reminder to be thorough in the analysis and clear in the explanation.